**Customer use** is a Verification Portal answer to choose carefully when getting Enterprise Frontier Safeguards (in beta on Claude Platform). Your answer about use can take effect immediately, and switching to Customer use ends access that's only for internal use and can block some requests. You can't move back to **Internal use** yourself, nor can you remove a record that an organization doesn't process protected health information (PHI). Contact Anthropic support for either.